While reviewing a colleague's MCP server for a hotel booking service, a tech lead finds the same request code pasted into every tool, each copy with a different timeout. The complete example in Anthropic's mcp-builder Python guide, in the anthropics/skills repository, avoids this by sending all API calls through one shared helper:

```python
async def _make_api_request(endpoint: str, method: str = "GET", **kwargs) -> dict:
    '''Reusable function for all API calls.'''
    async with httpx.AsyncClient() as client:
        response = await client.request(
            method,
            f"{API_BASE_URL}/{endpoint}",
            timeout=30.0,
            **kwargs
        )
        response.raise_for_status()
        return response.json()
```

The helper opens an `httpx.AsyncClient`, joins the endpoint to the `API_BASE_URL` constant, and applies `timeout=30.0`. The method defaults to `"GET"`, and extra keyword arguments such as `params` pass through to `client.request`. It then calls `response.raise_for_status()` and returns `response.json()`.